**Why bother with a readiness grace period on the Claude apps gateway? Can't I just aim the readiness probe at `/healthz`?**

You can, and replicas will keep passing the probe through a Postgres outage. The drawback is that `/healthz` never reports not-ready. A replica whose Postgres connection doesn't recover goes on passing, so the probe can't take it out of rotation. A grace period is bounded: with the probe on `/readyz` and `store.readiness_grace_seconds` set, a replica reports ready only for up to that many seconds after the store stops answering. Set it longer than your database failover takes, for example `300`. It requires Claude Code v2.1.282 or later on the gateway server.